**When the k12-lesson-differentiation skill takes its Word path, does it also create an artifact or a Claude Doc alongside the files?**

No. The k12-lesson-differentiation skill, published in Anthropic's anthropics/k12-teacher-skills GitHub repository, adapts an existing lesson into tiered versions for students below, at and above proficiency level. Its Word path is the delivery route where the finished materials are editable Word files. On that path every document is a Word file, and the skill's instructions state that "no artifact or Claude Doc is made." The teacher receives a teacher plan and three group worksheets as `.docx` files that can be opened and edited in Word.